`Zoom-Chat-Neural-Search-Assistant-Sample` is an official Zoom Team Chat sample that the partner-built Zoom plugin, in Anthropic's `knowledge-work-plugins` repository, describes as a Cerebras and Exa search bot. Two more Team Chat samples in the plugin's repository list connect to outside services. `zoom-teams-chat-snowflake-sample` is a Snowflake and Cortex integration, and `zoom-erp-chatbot-sample` is an Oracle ERP integration. Zoom hosts the three repositories under github.com/zoom.